**Q: I typed `/fast` in a Code session in my company's Claude Desktop, and it says fast mode isn't available. Did I configure something wrong?**

No. If your company uses a third-party (3P) deployment, that message is expected. Claude Desktop v2.9939.2 (2026-09-24) changed third-party Code and Cowork sessions to start Claude Code with fast mode turned off. Since that release, running the command in such a session reports that fast mode is not available:

```
/fast
```

The change covered both kinds of session, so moving the work from the Code tab to Cowork in the same deployment doesn't give you fast mode either.